Before building an admin dashboard table of service account memberships, front-end developer Noor needs to know what the data looks like so she can choose her columns.

The data comes from List Workspaces For Service Account, a beta Claude API endpoint (`GET /v1/organizations/service_accounts/{service_account_id}/workspaces`) that requires an `org:admin` OAuth access token and does not accept Admin API keys. Its response has two top-level fields. `data` is an array of `BetaServiceAccountWorkspaceMember` objects, and `next_page` is a string cursor for the next page, or null when no more results remain. An example 200 response:

```json
{
  "data": [
    {
      "created_by_actor_id": "created_by_actor_id",
      "implicit": true,
      "service_account_id": "service_account_id",
      "type": "service_account_workspace_member",
      "workspace_id": "workspace_id",
      "workspace_role": "workspace_admin"
    }
  ],
  "next_page": "next_page"
}
```

Noor can map `workspace_id`, `workspace_role` and `implicit` to columns and use `next_page` to drive a "load more" button.